# Incident review: a booking agent and the word "two"

**Summary.** A travel agent built on the Claude API with `claude-opus-5-6` crashed while reserving seats. The reservation function expected `passengers: int`, and the tool call it received held a string.

**What happened.** The booking tool had a JSON Schema but was not marked strict. Without strict mode, Claude might fill an integer field with `passengers: "two"` or `passengers: "2"`. Our function did arithmetic on the value and raised a runtime error.

**Root cause.** We treated the schema as a guarantee when nothing enforced it. Non-strict tool inputs can go wrong in two ways: a value can have an incompatible type, such as `"2"` where `2` belongs, or a required field can be left out. Either one breaks the function that consumes the call, and a reliable agentic system needs guaranteed schema conformance to avoid both.

**Fix.** We added `strict: true` to the tool definition. This setting enables strict tool use, which validates tool parameters and holds Claude's inputs to the tool's JSON Schema. The same booking request now yields `passengers: 2`.

**Handler change.** The type-safety guarantee holds when the response's stop reason is `tool_use`. In that case the `input` matches `input_schema`, and the tool `name` is one we supplied or a server tool. Our dispatcher now reads the stop reason first and runs calls only under that condition.

**Follow-up.** We are auditing our remaining tools against the four needs that strict tool use serves: validating tool parameters, building agentic workflows, ensuring type-safe function calls, and handling complex tools with nested properties.